**Will a mismatch between my web tool domains and environment hosts always fail loudly?**

Not always. Suppose an enabled web tool in Claude Managed Agents (beta) has an `allowed_domains` entry that falls outside the `allowed_hosts` of a `limited` environment. Creating a session then fails with a 400 error, and a session update that adds such an entry fails the same way.

Deployments behave differently. A session that a deployment starts, either on its schedule or through a manual run, is created despite the mismatch. The tool simply returns nothing from hosts outside `allowed_hosts`. If a deployment's agent gets empty web results, compare the two lists.